**Question:** Our Bedrock integration still has a comment saying search result blocks are "beta only, needs header." Is that comment out of date?

**Answer:** Yes, it is out of date. Claude's search result content blocks, the block type used to pass search results in message content, have been available on Amazon Bedrock with no beta header required since November 21, 2025. A request to Claude through Bedrock can include these blocks without opting in to a beta. You can update the comment, and if your code adds a beta header solely for search result content blocks on Amazon Bedrock, that header is no longer needed. Keep any headers that your requests send for other features that are still in beta.